**MCP prompts**

A prompt in a Model Context Protocol (MCP) server is a pre-built, high-quality set of instructions that the server defines and offers to its clients. A client application can use one of these prompts in place of writing its own instructions from scratch. Each prompt works as a carefully crafted template, meant to get better results from Claude than the wording a user would likely produce unaided.